**How do I check which files and skills a Managed Agents session had, and what it changed in memory?**

Look at the **Resources** tab of the Inspector. The Inspector is the side panel, toggled with `d`, in the Console's session viewer for Claude Managed Agents, which Developers and Admins can open from the sidebar under **Managed Agents** and **Sessions**.

That tab shows:

- mounted files
- repos
- memory stores, including the memory changes made per session
- files in `/mnt/session/outputs`
- skills under `/workspace/skills`

No code is needed, so it's a quick way to confirm that a file or repo you expected was really mounted.